The performance-report skill in Anthropic's marketing plugin gives three rules on a marketing dashboard's colors, size and refresh rate. Color coding should be consistent, with green meaning on track, yellow meaning at risk and red meaning off track. The dashboard should fit on one page or screen, and detail goes in an appendix. Its update cadence should match the decision cadence, for example real-time for paid and weekly for content.